**Building a multi-turn exchange from a template**

Some tasks call for more than a single instruction: a sequence of user and assistant turns can set up a richer conversation for Claude. A Model Context Protocol (MCP) server supports this because its templates produce a list of messages rather than one string, and Claude receives that list directly. The list is the return value of an MCP prompt function, annotated in Python as:

```python
-> list[base.Message]
```